**Q: I'm a climate researcher. Is the MCP scientific computing group really just for physicists?**

No, your field is named in its scope. The Scientific Computing Interest Group of the Model Context Protocol (MCP) community collects requirements from physics, chemistry, biology, earth and climate science, astronomy, and engineering. Its charter calls this activity "cross-domain use-case determination." Besides collecting each domain's needs, the group identifies the requirements that recur across them. For example, if a climate researcher and an astronomer both described trouble with datasets too large for a model's context, that shared need is the sort of recurring requirement the group looks for. Practitioners from research and from industry are both part of its audience.